A general counsel at a small software firm has a short gap on his calendar and wants to know how long onboarding an IP assistant will take and what to have ready. The scripted opening of the cold-start interview in the ip-legal plugin (Anthropic's claude-for-legal repository) says it takes about ten to fifteen minutes. Questions come first, in batches. After that, he is asked to point to practice documents he already has: a portfolio list, brand guidelines, a cease-and-desist (C&D) template and an open source (OSS) policy. The aim is to extract positions from them instead of making him re-type. The opening explains that the assistant wants to learn his practice-area mix, enforcement posture, approval chain and deal-breakers before drafting anything, running a clearance or touching his portfolio.